# Worked example: a chat composer on the TypeScript Claude Agent SDK 0.3.277

A developer builds a desktop front end for Claude Code with a text box, a slash-command menu, a usage panel and an effort picker.

**Pasting.** A user types "Why does this fail?" and pastes a stack trace. The app sends the question as the prompt and the trace in `pasted_content`, which 0.3.277 added to `SDKUserMessage` for text that was pasted rather than typed. The pasted text is appended after the typed prompt.

**The command menu.** Each entry is a `SlashCommand`. Version 0.3.277 added an optional `builtin` field, set for commands built into Claude Code, and the app groups its menu by it.

**Running a command.** When a slash command runs without entering the model loop, the turn's result names it in `local_command` (added in 0.3.268). The app files results by `result_index`, from the same release, which numbers them from 0 in delivery order within the run.

**The usage panel.** The assistant message that delivers a headless `/usage` result carries `usage_report`, introduced in 0.3.273. This `SDKUsageReport` contains session totals, the plan's usage rows and extra usage. Version 0.3.277 made every usage row carry `severity` and `is_active`. It also limited the report to rows from a live server reply, with none relayed while the usage fetch is failing. The panel therefore does not present a report without rows as zero usage.

**The effort picker.** The app calls `updateSettings()` with the `'userSettings'` source from 0.3.277. That source accepts `effortLevel` alone and stores it for the session's current model, the way `/effort` does.